**RFC 6750 in MCP authorization**

RFC 6750 is the Bearer Token Usage specification, one of the standards that Model Context Protocol (MCP) authorization builds on. Once an MCP client holds an access token, it sends it with its requests to the HTTP-based MCP server. For debugging, a token can be sent by hand to an example server at `http://localhost:3000/mcp` to see whether it returns `401` or `403`:

```bash
curl -i -X POST http://localhost:3000/mcp -H "Content-Type: application/json" -H "Authorization: Bearer <token>"
```